**If nobody picked a branch for a deployment's GitHub repository, it checks out the repo's default branch, right? I'm reading this through `anthropic_beta_deployment`.**

Yes. In the Anthropic Terraform provider's `anthropic_beta_deployment` data source, `resources.github_repository.checkout` gives the branch or commit to check out, and it defaults to the repository's default branch. Two nested attributes sit under `checkout`. One is `branch`, whose `name` string is the branch name to check out. The other is `commit`, whose `sha` string is the full commit SHA to check out. Written out in full, the paths are `resources.github_repository.checkout.branch.name` and `resources.github_repository.checkout.commit.sha`, and both are read-only.